**Processing Read results from Claude Code before v2.1.317 (TypeScript Agent SDK)**

Results that an earlier Claude Code version produced, whether live or saved, can have `type: "file_unchanged"`, a value missing from `FileReadOutput` since Agent SDK v0.3.317. Widen the type at the point where the user message's `tool_use_result` is read. Two import paths are involved: `SDKUserMessage` comes from `@anthropic-ai/claude-agent-sdk`, while `FileReadOutput` comes from its `/sdk-tools` entry. A locally declared `FileUnchanged` type and a `readResult` cast restore the check.

```typescript
import type { SDKUserMessage } from "@anthropic-ai/claude-agent-sdk";
import type { FileReadOutput } from "@anthropic-ai/claude-agent-sdk/sdk-tools";

type FileUnchanged = { type: "file_unchanged"; file: { filePath: string }; source?: "seeded" };

function readResult(message: SDKUserMessage) {
  return message.tool_use_result as FileReadOutput | FileUnchanged;
}

function isUnchanged(message: SDKUserMessage) {
  return readResult(message).type === "file_unchanged";
}
```